Two moments in a request let Claude Code recover from API-side trouble on its own. The first is before anything from Claude has streamed, when a timeout, an overload or a server error triggers an automatic retry. The second falls after thinking is done and before any text or tool call begins, when overloaded responses and server errors are retried, with server errors limited to two retries. Versions earlier than v2.1.284 did not retry at that second moment and ended the turn with the error.